**Q: Am I right that the classic scope list doesn't say which endpoints `qm_interactions:write` maps to? I can't find any.**

You're right. In the `classic-scopes.md` reference of the Zoom plugin (anthropics/knowledge-work-plugins on GitHub), the Zoom Quality Management group of classic OAuth scopes holds two entries, `qm_interactions:write` and `qm_interactions:write:admin`. Both have the identical description "Manage the interactions." Neither one is followed by a list of associated APIs. That sets them apart from neighboring scopes in the file, such as `meeting_summary:write`, which names Delete a meeting or webinar summary as its associated API.